Claude Fable 5.1 set new best scores on one customer's research suite, according to a quote on Anthropic's Claude Platform page. On one task it came up with a novel solution along a completely different axis from anything the customer had seen from other models or human researchers, and its results rose well above the previous plateau. The customer judged the model better at creative problem solving and at reaching the "flash of insight" a difficult problem needs.